Claude for PowerPoint sends conversations to Anthropic when the user signs in with a Claude account and connects directly to Anthropic. What is sent includes the content that Claude reads from the presentation and any files the user attaches. Clearing chat history in the add-in removes only the copy in the browser, and it does not delete the messages or attached files that Anthropic keeps.